A product manager at a young startup keeps hearing that customers like what her tool does but dislike how its output looks. She is searching for another company that heard the same split verdict.

Rocket (Rocket.new), which generates websites with Claude, is one example. According to Anthropic's case study, Rocket's team of 35 engineers focused from the start on depth: generating complete, multi-page website experiences from a single prompt instead of making users refine their way to a finished product. Early user feedback validated that approach but pointed to a gap. Vishal Virani, Rocket's CEO and co-founder, put it this way: "The constant feedback was that our solutioning is good, but the designs look outdated."

Users wanted both things together, namely the comprehensive output Rocket was known for and a design quality that felt current and intuitive.